Subskill 2, Decision & Notification, is the second stage of the prior-auth-review-skill in Anthropic's anthropics/healthcare repository, and it follows `references/02-decision-notification.md`. It loads the assessment from Subskill 1 (Intake & Assessment), has the recommendation confirmed or overridden, generates content specific to the decision, creates a provider notification letter and documents the audit trail. Its outputs are `waypoints/decision.json`, the final decision, and `outputs/notification_letter.txt`, the provider notification. The skill puts the duration at 1-2 minutes.